**Which gateway model serves a tier request**

A user of Claude Desktop on third-party (3P) may pick one model while a sub-agent asks for the `sonnet` tier. The app and its sessions then turn to the model that the LLM gateway has marked as serving that tier, regardless of the user's choice. The gateway sets this mark on model objects in its `/v1/models` response, with the optional `anthropic_family_tier` field and values like `sonnet` or `opus`. Ties between models of the same tier are settled by `is_family_default: true`. Both work only if the app makes that call.